`phoneUserVoiceMails` and `accountVoiceMails` are the operation IDs of the two voicemail listing calls in the Zoom Phone API. The first gets the voicemails of a single user and needs that user's ID in its path. The second gets the account's voicemails, and its path has no parameter. The Zoom plugin's rest-api skill, in anthropics/knowledge-work-plugins, records both under the Voicemails tag.

```
GET /phone/users/{userId}/voice_mails   phoneUserVoiceMails
GET /phone/voice_mails                  accountVoiceMails
```